The `inference_data_privacy` object (`inferenceDataPrivacy` in Java and PHP, `InferenceDataPrivacy` in C# and Go) works in a Claude Admin API Create Workspace request as well as in an update. Sent at creation, it attaches your Amazon S3 bucket to the new workspace, which uses Enterprise Frontier Safeguards (EFS, beta) even in an organization with Legacy Zero Data Retention (ZDR). The attach still takes time to take effect. The settings are the ones used for an attach, shown as a Python dictionary:

```python
inference_data_privacy = {
    "safeguards_storage": {
        "type": "external",
        "external_storage_id": "estrg_01SDCCSbTxrXDpWc1phhtcfK",
    },
    "human_review": {"type": "disabled"},
}
```